The Owner's part in a Claude Enterprise MCP tunnel leak response, open to an Owner or a Primary Owner, happens on the tunnel's page: revoking the leaked token, then comparing **Certificates** and checking each token. That page is reached through **Organization settings > Tunnels** in claude.ai (https://claude.ai/admin-settings/tunnels). Everything not assigned to the Owner falls to the engineer who runs the tunnel stack, including listing the certificate authorities (CAs) that ought to be on the tunnel.